A curriculum designer at a teachers' college is drafting an AI course and wants to compare her guiding ideas with those of another team that has built one.

Anthropic set out five learning design principles for Claude Academy, its educational resource for AI users, in a post dated August 20, 2026. The first is that AI education should increase human agency. The second is that mindsets matter. The third holds that safe and effective AI use extends far beyond the interactions someone has with AI. The fourth is that learning takes effort. The fifth says that once you learn to use AI, it can supercharge your learning on any topic.

In practice, Anthropic organizes lessons around learners' problems, favors durable mindsets over feature mastery, teaches delegation and disclosure, builds in practice with Claude, and presents Claude as a learning partner for other subjects.